An indie game studio generates character dialogue with Claude through Foundry. To grade that dialogue, a developer pastes in a scoring snippet from a side project. The snippet makes a judge call, a request asking a model to grade an output, and it was written for the first-party Anthropic API.

The snippet needs adapting before it belongs in this eval. Client classes and model-ID formats are specific to each provider: the first-party Anthropic API, Claude Platform on AWS, Amazon Bedrock, Vertex AI and Foundry. All code written for an eval runner, judge calls included, must use the client class and model-ID format of the provider that the app under test calls. So the developer checks the dialogue generator's entry point, confirms that it calls Foundry, and rewrites the judge call to match it.